Before each weekly briefing, an executive assistant downloads files from SharePoint, copies email threads out of Outlook, and pastes everything into Claude Desktop by hand. He would like Claude to reach that material directly.

Claude for Government offers the **Microsoft 365** connector for this. A connector links Claude to another system, and this one lets members reach the agency's Microsoft 365 content, including SharePoint, OneDrive, Outlook, and Teams, from Claude Desktop. It is off until a tenant administrator or organization owner enters a **Tenant ID** and **Client ID** for it under **Integrations** on the admin portal's **Config** page. After that, each member signs in with their own Microsoft account. When he files the request, the assistant should ask for the connector by name, because it is separate from the Claude for Microsoft 365 add-in.